Dalia runs operations for a freight broker and is about to deploy a Claude Agent SDK agent that reads shipment files. Her first draft stores the credentials for the company's backend services on the same machine, in the same environment as the agent. She wonders what happens if a file the agent reads contains hidden instructions.

What she needs is a security boundary, which separates components that have different trust levels. In a high-security Claude Code or Agent SDK deployment, sensitive resources such as credentials can sit outside the boundary that contains the agent. If something goes wrong in the agent's environment, whatever is outside that boundary remains protected. Dalia puts the agent on one side and the credentials on the other. One way to still use them is a proxy outside the agent's environment that adds the credential to the agent's requests.